A freelance journalist is writing about why pump prices moved over the past year. Today's oil price alone will not carry the story. He needs past prices, signs of how much is being drilled and produced, and some view of refiners' margins, and he would like to work through it with Claude.

The OilPriceAPI plugin, an energy commodity MCP server listed in the Claude marketplace, goes beyond live spot prices. Its listing says it also provides historical data, futures curves, refining spreads, rig counts, OPEC production, price alerts and multi-commodity market briefs. For his article, historical data supplies the past prices, rig counts and OPEC production speak to supply, and refining spreads address the gap between crude and refined fuels. Futures curves show prices for later delivery dates, while a multi-commodity market brief covers several commodities together.